**Prompt review: a forecasting request to Claude**

An analyst submitted this prompt for review before using it with Claude on a financial driver model, a forecast calculated from underlying assumptions:

```
Update our forecast for next year and write something up for leadership.
```

**Comment 1: say where the forecast starts.** Nothing here tells Claude to load the results of the period that just closed. Writing "pull the latest actuals into the driver model" rebases the forecast on those results. Each scenario then begins at the same true-up, and nobody has to finish a manual roll-forward before planning can continue.

**Comment 2: ask for the record of changes.** Leadership's first request is the audit trail. The phrase "list the assumptions you changed and by how much" produces it. With that log showing the what, the memo can concentrate on the why.

**Suggested replacement**, which is the prompt that Claude Academy recommends:

```
Pull the latest actuals into the driver model, extend it through the next four quarters, and run base, upside, and downside scenarios. For each scenario list the assumptions you changed and by how much, then write a one-page memo explaining what drives the difference between them in plain English for the leadership review.
```

**Comment 3: two optional improvements.** Append "flag anything you're not confident about" so that you know which parts of the draft to check first. If you have a memo whose style you like, drop it into the working folder, the folder on your machine that you gave Claude access to in the Claude desktop app. Claude matches the structure and voice of that example.